**I'm nervous about a mistyped command wiping out our service accounts and federation rules. Should I add `deletion_protection = true` all over my Anthropic Terraform config?**

You don't need to, since `true` is already the default. That default also covers resources you import and resources that an earlier build of the Anthropic Terraform provider created. As long as `deletion_protection` is on, the provider stops with an error rather than destroy or replace the resource.

Both types you mention have the argument: `anthropic_service_account` and `anthropic_federation_rule`. `anthropic_workspace` and `anthropic_skill` are two more examples. These four aren't the full list, so check a resource's page on the [Terraform Registry](https://registry.terraform.io/providers/anthropics/anthropic/latest/docs), which shows the argument when the resource has it.